**Q: Am I right that the Aiera plugin keeps Third Bridge events apart from its regular event tools? A colleague mentioned it and I wanted to double-check before I go looking.**

Yes, your colleague has it right. In the Claude marketplace, the Aiera plugin (which gives access to Aiera's financial data APIs, live events among them) lists three general event tools: `find_events`, `get_event` and `get_upcoming_events`. Third Bridge events have their own pair of tools, named `find_third_bridge_events` and `get_third_bridge_event`. Counting both groups, five of the plugin's 18 tools deal with events of some kind.